**Q: I keep seeing a procedure-coding skill mentioned for Anthropic's healthcare plugin. What does it do, and when would I use it?**

The procedure-coding skill lives at `plugins/healthcare/skills/procedure-coding` in Anthropic's anthropics/healthcare GitHub repository. It takes the clinical documentation for one encounter and assigns CPT and HCPCS Level II procedure codes the way a professional coder builds the claim. It is meant for requests like "code this encounter for procedures", "what CPT codes apply", "assign HCPCS codes" or "code this op note". More generally, it applies whenever visit notes or operative reports need to be turned into claim-ready procedure codes. Diagnosis coding is handled by a sibling skill, `icd10-cm`.